An interactive HTML artifact is one output Claude can build from a photo of a handwritten recipe. The artifact is an interactive page that Claude creates, and for a recipe it can hold a serving size adjuster that automatically recalculates ingredient quantities, a section of cultural context about the dish (for example a box titled "Explore the Tradition"), and the original handwritten recipe image on display. The user lists these elements in the prompt. Whether and how the artifact can be shared depends on the user's Claude plan.